A food-delivery startup converts restaurant menus into structured listings. Each Claude API request opens with a different restaurant's full menu text, followed by a one-line instruction. Hoping to save money, a developer flags every request for reuse, and the cost goes up instead.

The flag is `"cache_control": {"type": "ephemeral"}`, which turns on prompt caching up to the marked block. Caching pays off only when a later request begins with the same bytes, because it works as a prefix match. When prompts differ from the beginning every time, for example when the first 1K tokens vary per request, no reusable prefix exists. Each marked request then pays the cache-write premium to store an entry and gets zero reads in return. For this menu workload, the correct setting is to leave `cache_control` off the request altogether.